A pull request at a car-rental company adds an event notification directly to the S3 bucket where Anthropic drops investigation requests. It copies the pattern the team uses on its other buckets.

The reviewer should ask for a different approach. This is the Case bucket for Enterprise Frontier Safeguards (beta) on Claude Platform, and Anthropic doesn't recommend changing its notification settings to get alerts for Safety Cases, the requests to investigate messages. The setup file asks you not to edit the bucket's configuration after deployment. The one exception is setting `ReviewExpiryDays`.

Alerts on Amazon S3 can come from outside the bucket. The team can list `review-cases/` and `review-notices/` on a schedule with `ListObjectsV2` and alert on new objects, or turn on AWS CloudTrail data events for those prefixes and match `PutObject` and `CompleteMultipartUpload` in an Amazon EventBridge rule.